Inviting a member to a Claude Console organization through the Admin API counts as a sensitive action, and by default sensitive actions in these organizations require an `org:admin` access token instead of a key. A developer automating service accounts, federation issuers or federation rules on Claude Platform needs that token too, because the endpoints for those three resources take no other credential.